How costly is a missed finding, and how much do price and speed matter? In Claude Managed Agents (beta), the answers decide whether a dynamic workflow run gets a reviewer. A quick or cheap job goes without, because reviewing adds roughly one agent for each item. An audit, a review, research, or work where accuracy or completeness is stressed gets one: a second agent examines every item, flagged or not, and whatever fails is redone and reviewed again. This arrangement, requested in the `system` prompt, is the second look.